**Does observability tooling need attention when upgrading the Anthropic Python SDK?**

*SRE here. We auto-instrument outbound HTTP with OpenTelemetry and Sentry, and the app team is moving `anthropic` from 0.x to 1.x next sprint.*

Yes, put it on the upgrade checklist. Tracing and application performance monitoring (APM) integrations that work by patching `httpx` silently stop seeing SDK traffic on 1.x, because the `anthropic` Python SDK now uses `httpx2`, the maintained fork of `httpx`, as its HTTP layer.

Three searches locate the instrumentation:

```bash
rg -n -F "HTTPXClientInstrumentor"
rg -n -F "opentelemetry.instrumentation.httpx"
rg -n -F "HttpxIntegration"
```

The first two belong to OpenTelemetry and the third to Sentry. Since the loss is silent, review each hit as part of the upgrade instead of relying on a failure to reveal it.